**Same model, possibly a different default level**

Knowing a model's default effort on the Messages API doesn't tell you what an agent will get on Claude Managed Agents (beta). After a model update that names no level, an agent whose new model accepts one receives a default that might not match. An explicit choice removes the guesswork: take the new model's recommended level as the starting point, decide anew for every model, and send the result as `effort` within `model`.